**Renaming or rewording a Claude Tag Bundle from code**

To give a Claude Tag Bundle a new name, rewrite its description, or replace the instructions it passes to Claude, an organization can make a single API call. Bundles are the named sets of access that Claude uses in Slack channels and workspaces. The call is Update Bundle, a beta method of the Claude API, sent as `POST /v1/organizations/claude_tag/bundles/{bundle_id}`. It does not work on the Bundles that are managed in claude.ai, which return 400.